**Q: In `docker-compose.yml` for self-hosted Claude Managed Agents there's a commented-out `volumes:` block under `cma-server`. Should I uncomment it for agent identity and keep the line above it?**

Uncomment the block, but delete the line above it. To give the `cma-server` service the agent identity signing key, remove its `volumes: *server_mounts` line and uncomment the `volumes:` block that sits below.

That edit has a side effect. The `cma-server` service no longer reads the `x-server-mounts` list afterward. If you ever changed that list, make the same change inside the uncommented `volumes:` block, or the service won't pick it up. If you never changed `x-server-mounts`, there's nothing to copy.